Losing the eligibility mark is a side effect of deleting a user profile on Claude Platform, and that mark covers zero data retention (ZDR) as well as Enterprise Frontier Safeguards (EFS). A platform therefore puts a customer who keeps ZDR on a new profile that is already approved, and deletes the old one only afterward. Swaps of this kind aren't routine, since a customer still being served should keep an unchanged profile. Any replacement is bounded by the limit on changes.